**Setting OpenTelemetry collector authentication in Claude Desktop**

Administrators who need to choose how Claude Desktop authenticates to an OpenTelemetry collector gained a setting for it on 2026-08-13, in release v1.30096.1. The two allowed values are `none` and `inference-credential`, and the enum that holds them is the MDM key `otlpAuthMode`. The same release introduced a string setting for a headers helper script, named `otlpHeadersHelper`. Deployments that use JSON (a local file or a bootstrap server) write these as `authMode` and `headersHelper` inside the `otlp` object.

```json
{
  "otlp": {
    "authMode": "inference-credential"
  }
}
```